Code Review, the pull request review plugin in the Claude marketplace on claude.com, can be customized by editing its command configuration. Users can change the confidence threshold, which has a default of 80 on a 0-100 scale and determines which findings are posted as comments. They can also customize the focus areas of the review: security, performance and accessibility.